**Is "inspect everything" the safe default for an MCP tunnel behind a TLS-intercepting proxy?**

*I figured full inspection is always the more secure pick for our Claude Enterprise MCP tunnel.*

It isn't a default. Let the forward proxy inspect all tunnel connections only if you trust it with both tunnel tokens, the setup token and the connect token. Without that trust, don't choose it. Exempting the tunnel client hides the connect token instead.

Full inspection brings two obligations. The forward proxy needs WebSocket settings. And after the tunnel client's image trusts the forward proxy's certificate authority (CA), that proxy is able to send requests of its own to your MCP servers, so require OAuth on every one of those servers.